Code that reads an agent's versions from the Claude API receives an object and not a bare array. In the response of the beta Managed Agents call `GET /v1/agents/{agent_id}/versions`, named List Agent Versions, the pagination cursor sits in an optional field, `next_page`, whose value is a string or null. The versions themselves sit in the array `data`, and the type of each element is `BetaManagedAgentsAgent`.